A business development manager keeps her fund's pipeline tracker, and every colleague describes transactions differently. One writes "bolt-on thing", another "partial stake". She wants a short, consistent set of labels for what kind of transaction each opportunity is.

Anthropic's private-equity plugin, in the GitHub repository anthropics/financial-services, includes a `deal-screening` skill that uses five labels for deal type: platform, add-on, recap, minority and carve-out. Deal type is one of the facts the skill tells Claude to extract in its first step, when it reads a CIM (confidential information memorandum), a teaser or a description of the company. It is pulled alongside the company's name, its financials, the asking price and the seller's motivation.

The manager can set her tracker's column to those same five values, so that it matches what the skill extracts for each screened deal.